Session_Join_Failed, Session_Need_Password and Session_Password_Wrong are the session error codes that the Zoom plugin's guide lists for the Zoom Video SDK for Linux. Session_Join_Failed is code 3001 and means the app failed to join. Session_Need_Password is code 3008 and means a password is required. Session_Password_Wrong is code 3009 and means the password was wrong. The guide is part of the anthropics/knowledge-work-plugins repository.